Mei, a research assistant, lists a memory store and sees two entries whose locations differ only in a capital letter. She asks whether they are duplicates and what rules these locations follow.

They are separate memories. In the Anthropic Terraform provider (public beta), each item from the `anthropic_beta_memories` data source has a `path` attribute, the hierarchical path of the memory within its store, such as `/projects/foo/notes.md`. Four rules apply. A path always starts with `/`. Paths are case-sensitive. They are unique within a store. They are at most 1,024 bytes long, a limit counted in bytes.

Because of case sensitivity, `/projects/foo/notes.md` and `/projects/foo/Notes.md` are different paths, and both can exist in one store without breaking uniqueness. When Mei compares paths in her own configuration, she needs to match the letter case exactly.